**Any rule I can paste so that Claude Opus 4.6 comments only the tricky bits and leaves untouched functions alone?**

Yes, take the documentation rule from Anthropic's sample prompt for minimizing overengineering, which addresses a tendency of Claude Opus 4.5 and Claude Opus 4.6:

```text
- Documentation: Don't add docstrings, comments, or type annotations to code you didn't
change. Only add comments where the logic isn't self-evident.
```

The first sentence protects code that Claude didn't modify, so those functions get no new docstrings, comments, or type annotations. The second sets the threshold for comments in general: they belong where a reader couldn't follow the logic from the code itself. An obvious loop would go uncommented, while a non-obvious calculation could still get an explanation.